Sam spent years as an executive assistant and is now learning to build agents. His complaint about the agent's meeting briefings is that he has to dig for the decision being requested, so he rearranges each one by hand under his own headings.

In the Chief of Staff breakout of Anthropic's agent-sdk-workshop repository, the suggested move is to add output structure to the system prompt, the agent's standing instructions in `config.py`. The example wording is:

```text
Briefings must have three sections: Context (what's happening), Ask (what decision is needed), Recommendation (your take).
```

Context covers what is going on, Ask names the decision required, and Recommendation carries the agent's own take. Sam adds the line, runs `./workshop breakout chief-of-staff` from the repo root, presses Enter for the default board meeting prep task, and checks whether the three sections appear.